A case that scores 1.00 with a Claude Code plugin and 0.33 without it shows `+0.67` under `Δ`, and the positive sign says the plugin improved the result. For a hint about what went wrong in a case, look at `NOTES`, which holds the explanation from the failing grader of highest weight, or the run's error, taken from runs where the plugin was loaded. Both columns sit alongside `CASE`, `WITH`, `W/OUT`, `RUNS` and `COST` in the `claude plugin eval` summary table.